**Allowing Claude for Intune while blocking other Claude mobile apps**

An organization that wants to block Claude for iOS and Claude for Android while leaving Claude for Intune unblocked should choose "Block unmanaged apps". If Claude for Intune must be blocked too, the option is "Block all mobile apps". When none of Claude's mobile apps should be blocked by this control, the choice is "No restriction". All three options belong to the organization setting named "Mobile app restriction".